The Data Minimization Strategy of the clinical-trial-protocol-skill (anthropics/life-sciences) has each step apply aggressive summarization. Three kinds of material are kept: the top results, 5-10 at most; key facts and IDs, such as NCT numbers and endpoint types; and a concise rationale of 2-3 sentences. Three kinds are discarded: raw MCP query results, which are not needed after analysis; full FDA guidance text, of which only excerpts and citations remain; and lower-ranked search results.